The `context_management` parameter on `/v1/messages` marks the requests covered by threshold compaction's data handling status. Threshold compaction is the Claude Messages API beta that summarizes older context at a token trigger, switched on by a `compact_20260112` edit in `context_management.edits`. For that endpoint, the status reads as follows: eligible for zero data retention, with restrictions that apply to Covered Models, and not eligible for HIPAA.